**Q: Subagent or advisor tool? I want a cheaper model doing most of the work but I can't tell which pattern fits.**

They fit different workload shapes on the Claude API. A subagent, optionally on a cheaper model, suits one self-contained step with bulky intermediate results. Avoid it when the deciding model needs that intermediate context to judge well.

The advisor tool suits mostly routine cases with a few hard ones: a cheaper driver model does the work and consults an advisor model. It works poorly when no cheap signal gates the consult, because the driver must spot hard cases itself. In the August 2026 Claude Cookbook cost-optimization guide, Sonnet at low effort with an Opus advisor scored 8/10, while Haiku subagents with Sonnet deciding scored 9/10 at about $0.019 per task.